The DAU/MAU ratio, or stickiness, compares daily active users with monthly active users. The metrics-review skill in Anthropic's product-management plugin says that values above 0.5 indicate a daily habit and that values below 0.2 suggest infrequent usage. It adds two points about active-user counts: the trend (growing, flat or declining) matters more than the absolute number, and users should be segmented by type because power users and casual users behave very differently.